**Q: I'm new to ECS. My JWT key, OIDC client secret and database URL for Claude apps gateway are in AWS Secrets Manager. How does the container actually get them?**

List them in the container's `secrets` array in the ECS task definition, with each secret's ARN in `valueFrom`. ECS then injects them as environment variables. The worked AWS example for Claude apps gateway (a working example, not a supported production deployment) maps three:

```json
"secrets": [
  { "name": "GATEWAY_JWT_SECRET",   "valueFrom": "<gateway-jwt-secret ARN>" },
  { "name": "OIDC_CLIENT_SECRET",   "valueFrom": "<gateway-oidc-client-secret ARN>" },
  { "name": "GATEWAY_POSTGRES_URL", "valueFrom": "<gateway-postgres-url ARN>" }
]
```

Each ARN is printed by the `aws secretsmanager create-secret` call that made the secret. The gateway's config file, `gateway.yaml`, refers to the variables as `${GATEWAY_JWT_SECRET}`, `${OIDC_CLIENT_SECRET}` and `${GATEWAY_POSTGRES_URL}`, and they resolve at boot.